**Before any `docker kill` or `kubectl delete`**

Killing a container or deleting a pod too early can bring the problem back, since a new sandbox can run the same tool call again. On self-hosted Claude Managed Agents you avoid this by pausing the session's own agent ahead of the stop, including when that agent is a coordinator. If you've already prepared a terminal and an administrator's credential for pausing agents, that same setup is what the manual sandbox stop requires.